An incident-triage agent built in Java calls log-reading tools over and over, and its conversation with Claude fills up with old tool traffic. The developer has written a loop that deletes stale entries from the history by hand and would like to retire it.

Context editing on the Claude API is the matching feature. In the Java SDK it is beta, so the request goes through `client.beta().messages()` and uses the `MessageCreateParams` from `com.anthropic.models.beta.messages`. The configuration is attached to the request builder in this form, with the rest of the builder chain elided:

```java
.contextManagement(BetaContextManagementConfig.builder()...)
```

What gets cleared is decided by the edit strategy. There are two classes to choose from: `BetaClearToolUses20250919Edit` for tool uses and `BetaClearThinking20251015Edit` for thinking. The triage agent's clutter comes from tools, so `BetaClearToolUses20250919Edit` fits.